A full disk or an exhausted disk quota can stop Claude Code from saving `~/.claude.json` or part of a session transcript. From Claude Code v2.1.317, a TypeScript Agent SDK application hears about it through a system message with `error_code` set to `"ENOSPC"` or `"EDQUOT"`. In `lost`, the value `"global_config"` stands for `~/.claude.json` and `"transcript"` for transcript data, while `transcript_session_ids`, when present, identifies the sessions missing lines. Space should be cleared before running again. The type is `SDKSessionWritesLostMessage`.

```typescript
if (message.type === "system" && message.subtype === "session_writes_lost") {
  console.log(message.error_code, message.lost);
}
```